# Adjusting SDK span size in Go, C#, TypeScript, Java, or PHP

A Go service whose Anthropic SDK spans are being truncated, or rejected as too large by a proxy, changes the OpenTelemetry content limit through `option.WithOpenTelemetryTracesMaxContentBytes()`. The C# equivalent is `Traces.MaxContentBytes`. Developers working in TypeScript, Java, or PHP use `traces.maxContentBytes`. This limit caps the content that a span carries in Full content mode, where prompts and responses are included. All of these are language-specific names for the SDK setting `traces.max_content_bytes`.